Keeping Claude's usage limits constantly visible and described in plain words is the stated aim of a Claude marketplace plugin from GLP Labs. The developer's tagline is bilingual: the Italian "I limiti di Claude sempre in vista, in parole semplici" follows an English version that says the same thing. Anyone browsing the marketplace's Claude settings category will find this plugin under the name Ampolletta.